**Design note: a PHP and C# team adopts Managed Agents**

*Context.* A team runs a PHP web application and a C# back-office service, and it describes its infrastructure in Terraform. Both programs will use Managed Agents on Claude Platform, and a few Claude Platform resources were already created during a prototype.

*SDK choice.* Anthropic publishes SDK repositories on GitHub for Python, TypeScript, Java, Go, Ruby, C#, PHP and Rust, so both of the team's languages are covered. The repositories follow the pattern `anthropics/anthropic-sdk-` plus a language suffix: `python`, `typescript`, `java`, `go`, `ruby`, `csharp`, `php` or `rust`. The two relevant here are `anthropics/anthropic-sdk-php` and `anthropics/anthropic-sdk-csharp`.

*PHP application.* Managed Agents support in the SDKs is beta. The PHP code reaches the agents API through this expression:

```php
$client->beta->agents
```

The params in the PHP SDK have names matching `BetaManagedAgents*`, that is, names starting with `BetaManagedAgents`.

*C# service.* The Anthropic SDK for C# comes as a NuGet package. Its beta Managed Agents types use the same `BetaManagedAgents*` naming, which gives developers a prefix to search for in the repository.

*Provisioning.* Terraform can manage Claude Platform resources, and it supports importing ones that already exist. The team plans to import the prototype's resources after checking how each resource behaves under Terraform.

*Open item.* Under Terraform, the credentials needed are specified for each kind of resource. Before the first run, the team will list the kinds it manages and confirm the credentials for every one.